`TokenEndpointAuth` is one of the fields of `anthropic.BetaManagedAgentsMCPOAuthRefreshParams`, the Go SDK type used for `Refresh` when an MCP OAuth credential is added to a Claude Managed Agents vault (a store of MCP server credentials). It is a union, and its `OfClientSecretPost` variant holds the client secret. The sibling fields are `TokenEndpoint`, `ClientID`, `RefreshToken` and `Scope`, the last of which is wrapped in `anthropic.String`.

```go
refresh := anthropic.BetaManagedAgentsMCPOAuthRefreshParams{
    TokenEndpoint: "https://slack.com/api/oauth.v2.access",
    ClientID:      "1234567890.0987654321",
    Scope:         anthropic.String("channels:read chat:write"),
    RefreshToken:  "xoxe-1-...",
    TokenEndpointAuth: anthropic.BetaManagedAgentsMCPOAuthRefreshParamsTokenEndpointAuthUnion{
        OfClientSecretPost: &anthropic.BetaManagedAgentsTokenEndpointAuthPostParam{
            ClientSecret: "abc123...",
        },
    },
}
```